**Q: If I allow `iamcredentials.googleapis.com` through our perimeter for Claude Tag, can Claude become any service account in the project?**

No. That VPC Service Controls ingress rule, needed when the Google Cloud identity connection names a service account and a perimeter around the service account's project restricts that API, only lets the federated identity (the principal Claude's exchanged token represents) request credentials for service accounts there. Whether a request succeeds is up to IAM, which determines the service accounts the identity may act as. One limit matters: the rule admits the identity from any network. Someone who steals the federated identity's credentials won't be stopped by the perimeter.